A partner drops a numbered document production on a second-year associate and says every event in the timeline must point back to the page that shows it.

The chronology skill in the litigation-legal plugin, from Anthropic's anthropics/claude-for-legal repository, has a mode for this work: `--documents`, the default for firm associates and paralegals. It focuses on production documents. The mode reads the case theory from the plugin's configuration and then extracts from one of three kinds of material: an eDiscovery export, a custodial file set, or a Bates-numbered production.

The output is production-centric. It presents what the documents show, with Bates citations, and tags events according to the case theory. That differs from the skill's `--matter` mode, which follows the history of the dispute as a whole. The associate gets a timeline whose citations the partner can trace into the production.